**Reviewing a pull request: it adds a Claude Tag credential for a password-protected service and also an allow entry for the same host "so traffic gets through." Are both needed?**

Not for the requests that the credential matches. Those need no domain entry (a Bundle rule that allows or blocks Claude's requests to a host), so the allow entry adds nothing for them.

The two features split the work by authentication. A service that requires a key or password gets a credential. An allow entry is meant for a service that needs no credential, such as a status API. Ask the author whether any uncredentialed requests to that host justify the entry. Note that the Claude Tag API is a beta open only to Claude Enterprise organizations.